Feature Dev is a Claude marketplace plugin that deploys three specialized agents as part of its feature development workflow. Their names are code-explorer, code-architect and code-reviewer. The first studies the existing codebase, the second proposes ways to implement the feature, and the third looks for bugs, security issues and convention violations.